A construction estimator remembers that someone wrote a note about revised steel costs on one of the bid spreadsheets, but she cannot recall the file's name. She also wants to be able to point to where any figure came from. Rockhopper MCP, available through the Claude marketplace, lets an AI assistant search enrolled files in three ways: by name, by comment text or by version notes. A remembered phrase from a comment is therefore something to search on even when the file name is forgotten. The assistant can then cite the specific version, change or comment it is drawing from. The search covers files enrolled in the Rockhopper workspace, and `search_files` is among the listed tools.